One vendor-emailing agent at a wedding planning app is frozen, and the database has to go back to an earlier copy. Flipping the whole system on afterward would let that agent work again, because a restore undoes pauses made after the backup.

Self-hosted Claude Managed Agents handles this with a staged return:

1. Start only the servers.
2. Pause the agents again, and redo later changes such as forced stops, archives, and deletes.
3. Copy the `/workspace` files of sessions that were just archived or are newer than the backup.
4. Set workspace retention (`CMA_SANDBOX_WORKSPACE_KEEP` or `dispatcher.retentionDays`) to `0`.
5. Start workers, then sandboxes.
6. Start a session with an agent that isn't paused, and see whether it can run a command.

The wedding app itself, like every application that calls the server, restarts only when that test succeeds.